The developer of a tenant maintenance portal wonders whether front-end JavaScript should turn the Claude login's one-time code into the user's identity. In Sign in with Claude (a Beta Service), the back end makes that request, so the ID token never passes through the browser. No SDK covers `auth.claude.com`, so this Python example uses `httpx`:

```python
response = httpx.post(
    "https://auth.claude.com/v1/oauth/token",
    json={
        "grant_type": "authorization_code",
        "code": code,
        "code_verifier": stored["code_verifier"],
        "redirect_uri": REDIRECT_URI,
        "client_id": CLIENT_ID,
        "client_assertion_type": "urn:ietf:params:oauth:client-assertion-type:jwt-bearer",
        "client_assertion": Path(os.environ["CLIENT_ASSERTION_FILE"]).read_text().strip(),
    },
)
response.raise_for_status()
```

Here `code_verifier` is the PKCE random value stored when the sign-in began. The client assertion is a short-lived JWT from the app's identity provider. An app with a client secret sends `client_secret` in place of the two assertion fields, and a public client leaves them out.

One warning applies: an authentication library might skip security checks if this call replaces its own token request.